**Decision guide: which answer can the Common Room roi-attribution skill give?**

The roi-attribution skill, part of the Common Room plugin for Claude, sorts questions about rep activity and Salesforce results by their shape. The shape decides how strong the answer can be.

*Is the question only about rep activity?* Then it belongs to the manager-report skill. The roi-attribution skill is for ROI, attribution, sourced-or-influenced pipeline questions, play or rep impact on deals, and QBR/EBR value reports.

*Does it ask for outcome counts or amounts?* Opportunities won or created, broken down by month, type or stage, can be reported exactly.

*Does it start from a narrow slice of actions?* For one rep, one segment or one month of actions, Path A shows which accounts went on to open opportunities. The result is attribution at the account level.

*Does it start from a short list of named deals?* With 10 or fewer named opportunities, Path B tests whether Common Room was on them first. This path works at the contact level, sees workflow actions only, and requires action logs to be enabled.

*Does it ask how much of all pipeline or all won business Common Room sourced?* Path C applies, and it offers only outcomes next to an activity trend, labelled as correlation.

Path C is limited for a technical reason. The skill states that rows of rep actions cannot be filtered by account, contact or domain, so attribution across the whole funnel isn't possible yet. When a question requires it, Claude is to say so at the start and propose the nearest path. Extrapolating attribution from a sample and presenting it as a total is ruled out.